The reconnect button on a genealogy site's research screen hangs forever. No error appears; the PHP call that should resume following the agent simply never comes back.

The cause is the HTTP client. A Claude Managed Agents session's event stream is open-ended, and PHP's default buffered PSR-18 client never returns for it. The PHP SDK accepts a different transporter, meaning the HTTP client used for a request, through `requestOptions`. A Guzzle client created with `'stream' => true` does the job:

```php
$streamingClient = new GuzzleHttp\Client(['stream' => true]);

$stream = $client->beta->sessions->events->streamStream(
    $session->id,
    requestOptions: ['transporter' => $streamingClient],
);
```

Only `streamStream()` calls need this; other calls, such as listing past events, keep the default client. When reconnecting, the site opens this stream first and lists the history afterwards, while the stream buffers.